**`session.status_idle` during a workflow run**

`session.status_idle` is the event that a Claude Managed Agents session (beta) sends when it goes idle. With dynamic workflows, where the agent starts workflow runs that spread work across threads, a running run suppresses this event. The session stays `running` even while none of the run's threads is working. One exception exists: an idle with `requires_action`, sent when no thread is working and one is waiting on your client. A run that is itself idle doesn't hold the session in `running`. Once every open run is idle, the session can report `idle`, either at the budget (`budget_reached`) or after an interrupt.